**Folder, entrypoint and frontmatter checks in the Zoom plugin's maintenance checklist**

The pre-merge maintenance checklist for the partner-built Zoom plugin in anthropics/knowledge-work-plugins asks contributors to confirm that they are editing the correct skill or product folder. It requires `SKILL.md` to remain the entrypoint in every skill directory. It also calls for verifying that the frontmatter, the header block at the top of the file, stays accurate. That covers `name`, `description` and any optional fields such as `triggers`, `argument-hint` or `user-invocable`.